**Not a gradual rollout**

A furniture-preview app's engineer assumes that a replacement signing key will reach customers in waves, with low-traffic organizations like theirs keeping the old signature until the next event arrives.

The Access Transparency transparency log (beta, Compliance API) handles it differently. When a new key replaces the ECDSA key, Anthropic takes three steps on a single day, called the switch date:

1. Signing with the new key begins.
2. The `axt-verify` release carrying the new key is published. `axt-verify` is the verification tool, and each release has its keys built in.
3. Every organization's latest checkpoint, the signed statement committing to the log's entries, is reissued under the new key.

The third step covers logs that have not grown, so an idle organization also sees the new signature that day. The engineer should upgrade `axt-verify` on the switch date regardless of traffic.